**The `pause_turn` stop reason with the code execution tool**

`pause_turn` is a stop reason that a Claude API response might include when it uses the code execution tool. It indicates that the API paused a long-running turn. To let Claude continue, pass the response back as-is in a subsequent request. That request should also carry the ID from the response's `container` object, which identifies the sandbox where the code ran, in the top-level `container` parameter. Without the ID, the request runs in a new container and files from earlier in the turn are lost.